Suppose a Python service sends a message to a session with the Anthropic SDK's beta method `client.beta.sessions.events.send` and wants that call to appear beneath a step named `summarize_issues` in its OpenTelemetry trace. Two pieces do this. `trace.get_tracer` returns a tracer named for the service, and `start_as_current_span` on that tracer supplies the context manager that goes around the SDK call.

```python
from opentelemetry import trace

events = [{"type": "user.message", "content": [{"type": "text", "text": "Summarize the open issues"}]}]

tracer = trace.get_tracer("my-service")
with tracer.start_as_current_span("summarize_issues"):
    client.beta.sessions.events.send(session.id, events=events)
```